**`claude_file_access_failed`**

`claude_file_access_failed` is an activity type in the Compliance API feed returned by `GET /v1/compliance/activities`. It records that a user was denied access to a file in Claude.ai. The `claude_file_id` field identifies the file the user could not access, as this excerpt of a record shows:

```json
{
  "type": "claude_file_access_failed",
  "claude_file_id": "claude_file_01HX..."
}
```